Inference hooks decide whether a governed request reaches the model; they don't change what a Claude product retains. The product stores prompts and responses under its own data retention rules with hooks on or off, which is why a message blocked on claude.ai stays in the conversation. The hooks system, which consults a Claude Enterprise organization's AI security server for verdicts, holds no copy of prompt or response content. It stores the hook configuration and activity metadata such as verdicts, timestamps and request identifiers.